Porting an app that calls Claude on Google's managed Agent Platform offering into another language means looking up a new SDK identifier. For Claude Models on Google Cloud (Google managed), a Ruby program uses `Anthropic::VertexClient`, PHP code uses `Anthropic\Vertex\Client`, and Go code uses `vertex.WithGoogleAuth()`. In C# the class is `AnthropicVertexClient`, in Rust `vertex::Client`, and in Java `VertexBackend`. All of them correspond to `AnthropicVertex` in the Anthropic client SDK.